An integration that "runs both ways" is how Anthropic described its link with Thomson Reuters on publishing "Claude for the legal industry," noting that Solve Intelligence, Harvey and others were doing likewise. One direction arrived with that release, which connected Claude to CoCounsel Legal. The other had been shown earlier, in February, when Thomson Reuters presented CoCounsel rebuilt on the Claude Agent SDK at the Anthropic event called Briefing: Enterprise Agents.